When a lab instrument's results exist only as a PDF, the tables have to come out of the document before anything can be converted to Allotrope Simple Model (ASM) format. pdfplumber does that extraction, and the extracted tables then pass through the same flexible fallback parsing used for instruments that the allotropy library doesn't support (Tier 2). This PDF-only route is Tier 3 in the parsing strategy of instrument-data-to-allotrope, a skill in the bio-research plugin of Anthropic's knowledge-work-plugins repository.